A customer-support platform is adding a second way to reach Claude through a cloud provider. Its code already enables an experimental feature on the Claude API, and the developer expects to need a table that translates feature names per cloud.

No translation is needed. Beta names, the identifiers for experimental Claude features, are identical on every platform that accepts them. These platforms take them in the `anthropic-beta` header, just as the Claude API does:

- Claude Platform on AWS
- Claude Models on Google Cloud (Anthropic managed)
- Claude Models on Google Cloud (Google managed)
- Claude in Microsoft Foundry

Acceptance is what varies: a given platform may not accept every beta. The developer should confirm that the target platform accepts the one in use. To send several betas on these platforms, she puts them in one header, comma-separated.